Choosing where Enterprise Frontier Safeguards (EFS, in beta) keeps encrypted prompts and responses for a Google Cloud project takes two separate actions. The first names the Cloud Storage buckets, plus Cloud KMS keys if the customer wants them, since keys are optional. The second opts the project in, as the Anthropic account team's setup guide explains, and EFS ignores a newly set bucket until that happens. The tool for the first action is found on the Claude API, not on Google Cloud's Agent Platform. It is the data controls API, also in beta.